**Decision guide: querying, totaling or visualising data with the Pigment plugin**

The Pigment plugin in the Claude marketplace includes separate skills for exploring data, aggregating it in a View and displaying it in a Frame. Three questions help to tell them apart.

**1. Is the task to query, explore or analyze data that already exists in a Pigment workspace?**
If so, the matching skill is `analyzing-pigment-data`. Its description says to always use it for this kind of work. Among the topics it covers are the analysis workflow, query formulation, data concepts, analysis patterns and ambiguity handling.

**2. Does a Pigment View need totals or subtotals, or is Sum the wrong way to roll up a value?**
Both situations are among the cases for `aggregating-view-data`, which is labeled an execution skill. When Sum does not fit, the other roll-ups that it names are average, min, max, count and last. A value that should show its highest figure instead of an added total, for example, calls for max.

**3. Is the work on a full-page, custom-coded visualisation that reads Pigment data?**
Pigment calls this a Frame, and it is written with JavaScript, canvas or inline SVG. The skill for it is `building-pigment-frames`. It is meant for new Frames as well as existing ones, since it applies to building, updating and troubleshooting alike.